**Q: We're splitting up a big department and I keep going back and forth on how large each group should be. Does Anthropic's HR plugin have a number for this, and does it say what goes wrong on either side?**

It has both. The org-planning skill in the human-resources plugin of anthropics/knowledge-work-plugins puts a healthy team size at 5-9 people. At the low end, it warns that a team of fewer than 4 is lonely. At the high end, it warns that a team of more than 12 is hard to manage. For your split, groups of five to nine people land in the skill's healthy range, whereas a group of three or a group of thirteen would match one of its warning signs.